Students ask a course-planning bot for the prerequisites of one class, and the bot has Claude read the university's entire catalog page to answer. Token usage is far out of proportion to the three lines that matter.

Dynamic filtering in the web fetch tool addresses this. With `web_fetch_20260209` or a later version, Claude writes and runs code that discards irrelevant content before it enters the context window. It works on Claude 4.6 and later models and on Claude Mythos Preview. A Python SDK request on `claude-sonnet-5-6` could carry:

```python
tools=[{"type": "web_fetch_20260318", "name": "web_fetch"}]
```

The filtering runs on the code execution tool, which the API enables automatically, so no extra entry in `tools` is required. Because of the filtering, these versions are not eligible by default for Legacy ZDR or EFS ZDR, where ZDR stands for Zero Data Retention.